**Claude for Android app integrations vary by device**

The app integrations in Claude for Android connect Claude to the phone's messaging, email, calendar, alarm, timer, location and map apps, and to Health Connect (in beta on Pro, Max, and Ultra plans only). Some of these features may vary depending on the specific Android version and the device manufacturer. That variation is one possible explanation when content or behavior appears different than expected.